To let a real-estate listing agent run a publishing command-line tool, a developer has been writing the API key into a file inside the sandbox. The agent can open that file like any other.

An `environment_variable` vault credential in Claude Managed Agents (beta) keeps the value out of reach. The credential is keyed by `secret_name`, the variable's name, and the sandbox stores only an opaque placeholder. When the agent initiates an outbound request, the placeholder is substituted with the real secret at egress, so the agent never sees the key.

Two conditions matter. The client must send the secret value verbatim in the outbound request, so the developer confirms that the tool does. Also, self-hosted sandboxes don't support this credential type yet. A team that self-hosts can get the same behavior by running its own proxy that replaces placeholder values with the real secrets at egress.